**Q: I changed the Microsoft 365 connector's default restriction to No restriction, yet some write tools in Claude remain off. Shouldn't that have unlocked everything?**

No restriction doesn't turn on a tool that is blocked by default. If your Team or Enterprise organization was using Claude's Microsoft 365 connector before write tools or the Teams write tools launched, some write tools stay blocked by default until at least December 9, 2026.

To turn one on sooner, go to Organization settings > Connectors, find "Microsoft 365," and set that specific tool to Always allow or Needs approval. It turns on right away. With Always allow, Claude may use the tool without asking anyone first. Organizations that have enabled HIPAA aren't part of the changes to default blocks and limits.